For years, a nursing lecturer named Helen has tracked her reading with highlighters, sticky notes and a printed list, one color per kind of study. She would like a single file that does this job for her next review.

Claude can create a research roadmap as a Word document after searching PubMed through a connection to that database. In Claude Academy's literature review example on the gut-brain axis, the roadmap included a visual overview of how the papers distribute across study types. It had detailed profiles of each priority paper, with relevance ratings and key findings. Categories were color-coded, and there was space for notes throughout. Helen can ask Claude for a Word document with color-coding by study type and room for notes. She should download and open the file, since the in-chat preview shows only basic structure.